Prebuilt self-hosted workers for Claude Managed Agents are a beta feature, and the beta status holds on every model. A worker is the process that claims sessions from a self-hosted sandbox environment's work queue and runs their tool calls. The prebuilt versions come in the `ant` CLI and in the Python, TypeScript and Go SDKs. Choosing a different model does not change the release stage: an agent on `claude-opus-5-6` and an agent on `claude-haiku-5-5` both use these workers in beta.